**The proof record in `mcp-registry-auth`**

The `mcp-registry-auth` file, hosted at `/.well-known/mcp-registry-auth` for HTTP authentication with the official MCP Registry (in preview), holds the proof record that the `mcp-publisher` login command prints:

```text
v=MCPv1; k=...; p=...
```

Here `k=` is the algorithm and `p=` is the public key. The response body may be no larger than 4096 bytes. An HTML error page fails verification even if it arrives with `200 OK`. The Registry trims surrounding whitespace and trailing newlines, so these alone cause no signature mismatch. The public-key data should be left unedited and unwrapped.